**Why didn't Claude search even though I gave it the web search tool?**

*So I added `web_search` to my Claude API call, asked `claude-opus-5-6` to explain recursion, and it just answered. No search at all. I thought including the tool meant it searches every time. Is something broken?*

Nothing is broken. Supplying the tool makes search available, and Claude chooses whether to use it. On supported models such as `claude-opus-5-6`, requests that rest on stable knowledge get a direct answer. That covers established facts, math, science fundamentals and coding concepts, and recursion is one of those. Claude also skips searching for creative writing and brainstorming, for analyzing material already present in the conversation, and for greetings or ordinary conversational turns. If you want a lookup, ask for one explicitly, since that is a search trigger.